Anyone fixing document extraction in the GitHub repository anthropics/healthcare has two files to change, not one. The first is `scripts/extract.ts` in the doc-extract skill of the Claude for Healthcare plugin. The second is `servers/documents/src/extract.mjs`, a separate copy that the contracts MCP server carries in order to keep its bundle self-contained. The doc-extract description states the rule directly: "port fixes to both."